Using her app's `response.usage` logs, a developer at a freight-quoting company estimated what three changes could save on the Claude API: prompt caching, trimming the carrier reference tables from the prompt, and batch processing. The percentages add up to more than the entire bill.

The estimates overlap, because several changes claim the same tokens. They are reconciled in three steps:

1. Compute each change's savings ceiling (the most it could save) unconditionally, as though no other change were made.
2. Rank the changes by that ceiling.
3. Deflate each ceiling by its overlap with the changes ranked above it.

If caching ranks first, the table-trimming figure loses whatever caching already counted, and the batch figure loses its overlap with both. After deflation the shortlist cannot sum past the bill. The rank reflects size only and does not set the order in which she applies the changes.